**Q: Defining types for text editor tool calls from the Claude API. What's common to all of them?**

Every call is a `tool_use` content block, which is how Claude requests a tool in a Messages API response. It has this envelope:

```json
{
  "type": "tool_use",
  "id": "toolu_...",
  "name": "str_replace_based_edit_tool",
  "input": {"command": "...", "path": "..."}
}
```

The `command` field takes exactly one of four strings: `view`, `str_replace`, `create` or `insert`. Other fields inside `input` depend on that value. A `view` call may add the optional `view_range`, `str_replace` adds `old_str` and `new_str`, `create` adds `file_text`, and `insert` adds `insert_line` and `insert_text`. Model `command` and `path` as the shared base and switch on `command` for the rest.